**Q: I take it the PubMed step in the Bio-Research plugin's problem-selection skill is only there to check whether someone has scooped me?**

Competition is just one of four uses. The Intuition Pumps workflow, which guides research ideation in the scientific-problem-selection skill of Anthropic's Bio-Research plugin, tells Claude to use PubMed to assess how general or specific the research problem is, to identify relevant methodological advances, to find analogous systems or approaches in other fields, and to determine the degree of competition. These searches belong to Phase 4, Literature Integration, which comes after ideas have been generated and evaluated against common traps.